**Q: I made an artifact with Claude that I open every day. Can it live outside the chat, like a regular app with an icon?**

Yes, on macOS and Windows. Claude Desktop v18.19841.1 (2026-12-01) added installing an artifact as an app with its own window and icon. It was released as a beta feature.

If you can't use it, three conditions are worth checking. On Enterprise plans, an owner must turn the feature on first. IT admins can also turn it off on a particular computer with settings in the policy templates. Finally, it isn't available in third-party deployments, meaning Claude Desktop deployed with a third-party provider.